**Q: I'm writing a backend job that calls the Zoom API with nobody clicking anything. My understanding is that Server-to-Server OAuth is the one to pick. Have I got that right?**

Yes. The Authentication Guide in the Zoom plugin, part of Anthropic's `knowledge-work-plugins` repository under `partner-built/zoom-plugin`, labels Server-to-Server OAuth "Recommended for Backend" and describes it as being for backend services that don't need user interaction. An unattended job fits that description.

The other OAuth option, User OAuth 2.0, suits a different case: applications that act on behalf of individual users. In that flow a person is redirected to Zoom and grants the app permission before the app receives a token.